**Where progress update tokens land in Claude API usage**

*I subtract `thinking_tokens` from `output_tokens` and call the remainder "the answer." On responses with progress updates, that remainder looks too big. Why?*

Progress updates are sitting in your remainder. The Claude API counts them toward `usage.output_tokens` at their full length, and it doesn't include them in `usage.output_tokens_details.thinking_tokens`. Subtracting the thinking count therefore removes only the thinking and leaves the progress updates next to the answer.

Since `output_tokens` is the number billed for the response, you pay for those updates as output tokens. A more accurate label for your computed figure is "non-thinking output," because it covers the answer plus any progress updates in that response.